Porting a Claude integration to Microsoft Foundry changes how higher output speed is requested. The developer removes `speed` from the request and points it at a deployment of a specially named model. For Claude Mythos 5.2 that model is `claude-mythos-5-2-fast`, for Claude Opus 5.5 it is `claude-opus-5-5-fast`, and for Claude Fable 5.2 it is `claude-fable-5-2-fast`. These IDs ending in `-fast` are Foundry's fast mode model IDs.